**Q: What's the switch that disables fork mode in Claude Code entirely?**

Set `CLAUDE_CODE_FORK_SUBAGENT` to `0`. That turns off fork mode, the mode in which Claude can start a fork (a subagent that inherits the whole conversation) on its own. The mode is on by default from Claude Code v2.1.302, and from v2.1.232 in an interactive terminal session.

Turning it off doesn't take forks away from you. You can still start one yourself with `/subtask` followed by a task, or with `/fork` when agent view is turned off.

There is also a narrower alternative: adding `"Agent(fork)"` to `permissions.deny` in your settings stops Claude from starting forks without turning fork mode off.